GitLab users can watch a merge request's state from the same Claude Code footer slot that otherwise holds the GitHub PR link. Gray underlining means draft, green means GitLab considers it mergeable, and every other open state is yellow. Running `glab mr merge`, `glab mr create`, another modifying `glab mr` command, or `git push` successfully in the session updates the display. It goes away after the merge request closes or merges. The clickable label reads `MR !N`, and it requires Claude Code v2.1.234 or later plus a logged-in `glab` CLI.